**The `RBACRoles` service in the Anthropic Go SDK (beta)**

`client.Beta.Organization.RBACRoles` reads an organization's RBAC (role-based access control) roles. `Get` takes an `rbacRoleID` string, calls GET /v1/organizations/rbac_roles/{rbac_role_id}, and returns `*anthropic.BetaRBACRole`. `List` takes an `anthropic.BetaOrganizationRBACRoleListParams` query, calls GET /v1/organizations/rbac_roles, and returns `*pagination.PageCursor[anthropic.BetaRBACRole]`. This beta service in the Anthropic Go SDK has no create, update or delete method, unlike `RBACGroups`.

```go
role, err := client.Beta.Organization.RBACRoles.Get(ctx, rbacRoleID)

page, err := client.Beta.Organization.RBACRoles.List(ctx,
	anthropic.BetaOrganizationRBACRoleListParams{})
```